**Confirming that a Claude Tag channel manager's role works**

After delegating a Slack channel's Claude Tag setup to someone, an admin can verify that the delegation took hold with one request. Have the person look for three cards: **Default model**, repositories, and access bundles. If those cards are visible to them, their channel manager role is working for that channel. The place to look is the channel's Configure page, reached by following the **Configure** link on one of Claude's replies.